No beta header and standard pricing were the terms for very long prompts on two Claude API models as of March 13, 2026. A developer sending, for example, 500k tokens to Claude Sonnet 4.6 or Claude Opus 4.6 had nothing to enable, since going beyond 200k tokens was handled automatically. Claude Sonnet 4.5 and Claude Sonnet 4 were the exceptions and kept beta status at that time. The capability that left beta was the 1M token context window.